Why would a role that calls Claude without trouble from signed server code fall short when a teammate uses a plain key in a script? A developer at a used-textbook marketplace hits this while writing a quick tool to tidy listing titles. He had assumed a key needed fewer permissions.

On Claude Platform on AWS it needs one more. Principals that use API keys require the same IAM permissions as principals that sign requests with SigV4 (AWS Signature Version 4), including two STS actions. They must also be granted an action specific to key authentication. The full set for calling the API with a key is:

```
aws-external-anthropic:CreateInference
sts:GetWebIdentityToken
sts:TagGetWebIdentityToken
aws-external-anthropic:CallWithBearerToken
```

`aws-external-anthropic:CreateInference` applies to the workspace. The marketplace's administrator grants `aws-external-anthropic:CallWithBearerToken` to the principals that should be allowed to authenticate with an API key, and keeps both STS actions in their policy.